The `/claude-api upgrade python` command and the v1 migration guide are the two resources for existing code written against the `httpx`-based Anthropic Python SDK. They matter because `anthropic`, the package for calling the Claude API, has been built on `httpx2` since version 1.0. The guide lives in the anthropics/anthropic-sdk-python GitHub repository at https://github.com/anthropics/anthropic-sdk-python/blob/main/MIGRATION.md.

```
/claude-api upgrade python
```